A customer who once confirmed that a Claude Platform organization processes no protected health information (PHI) cannot erase that confirmation on its own, and has to go to Anthropic support. The request deserves care, because afterward the organization's API requests can fail and it can lose Enterprise Frontier Safeguards (EFS, in beta). The item being removed is known as the no-PHI record.